History after a Resumable Messages fallback is sent back whole. In this Claude API beta (header `resumption-2026-10-08`), a turn that another model took over can contain tool calls with no result and text that the other model started again. The application removes neither from `messages`, since every complete block is returned as received. The API itself skips each tool call lacking a result that precedes a `fallback` block, the handoff marker, in the same `assistant` message. The application doesn't run those calls.